**Q: New to this API. How do I tell whether I've received all the users or there are more to fetch?**

Look at `next_page`. The Claude API's List User Activity endpoint, `GET /v1/organizations/analytics/users`, uses cursor-based pagination and answers with an object holding two things: `data`, the array of user activity rows, and `next_page`. If `next_page` is a string, it is the cursor for the following page. If it is null, no results remain and you can stop. The cursor is opaque, so treat it as a token and don't parse or construct it. The endpoint is open to Claude Enterprise organizations using an API key with the `read:analytics` scope.